**Live retrieve returns the latest version**

The live retrieve call, `GET /v1/memory_stores/{memory_store_id}/memories/{memory_id}`, always responds with the latest version of a memory in a Claude Managed Agents memory store (beta). A version is the immutable `memver_...` snapshot that each mutation creates. Earlier versions that are still retained come from the memory version endpoints instead. In the Python SDK the live call is `client.beta.memory_stores.memories.retrieve()`, while history is read with `client.beta.memory_stores.memory_versions.list()` and `client.beta.memory_stores.memory_versions.retrieve()`.